**The default `access` value and its risk**

`access` can be omitted when attaching a memory store (beta persistent text storage) to a Claude Managed Agents session, and omitting it means `read_write`. This Python entry for the `resources` array therefore lets the agent modify the store:

```python
{"type": "memory_store", "memory_store_id": store.id}
```

The danger appears when the agent processes untrusted input: user-supplied prompts, fetched web content, or output from third-party tools. A prompt injection that succeeds, meaning planted text that steers the agent, could get malicious content written into the store. Sessions that come afterward read that content as trusted memory.